Priya has written an in-chat seat map for a small theater's booking server, and it runs on her laptop. Before showing it to the box office manager, she wants to see it behave under the conditions that real users will have in Claude.

Her project is an MCP app, an MCP server that also serves interactive widgets rendered inside the chat. The `build-mcp-app` skill in Anthropic's `mcp-server-dev` plugin recommends testing one by adding the server as a custom connector in claude.ai. For local development like Priya's, the connector reaches the server through a Cloudflare tunnel.

The reason given is fidelity: this route exercises the real iframe sandbox in which the host renders the widget, and the real `hostContext`, the information that the host passes to the widget, such as `safeAreaInsets`. The skill links to https://claude.com/docs/connectors/building/testing for testing details.